**The first setting to change when a workload is slow or expensive**

When token spending is high or responses take too long, the main control on Claude Opus 5 is the effort parameter, which sets how much the model thinks. Dropping it to `medium` or `low` keeps quality strong at a fraction of the latency and token use of higher levels. Apply these two settings freely on Claude Opus 5, as long as your evals show that quality is maintained for the task.